Diego, an analyst who just joined the revenue team, wants Claude to answer a question from company data. He has been guessing, asking about one system after another in the channel to see which requests work.

One question replaces the guessing. With Claude Tag, he asks in the channel where his work happens:

```
@Claude what can you access from this channel?
```

Claude lists the tools and data sources it can reach there. The list is specific to the channel, because whoever sets Claude Tag up decides which tools each channel is connected to. Diego picks one source from the list and has Claude fetch a real item from it. If a tool he needs is missing, he asks whoever manages Claude Tag for the channel to connect it.